**Holding output to a house style**

A help widget designed around compact replies may find that open-ended analytical questions draw long responses while factual lookups draw brief ones. If the product relies on a particular verbosity, its prompt might need adjusting, for instance by asking for concise and focused responses, with non-essential context skipped and examples kept minimal. The variation comes from how Claude Sonnet 5 calibrates response length to task complexity rather than defaulting to a fixed verbosity.